**Usage analytics for Claude Science**

Usage analytics are one of the controls available to organizations using the Claude Science desktop app. They report adoption and session metrics, and they contain no conversation content, so what members wrote to Claude doesn't appear in them. The standalone app closed on December 16, 2026 (January 8, 2027 for Enterprise), and Claude Science is now in Claude.